**Q: My hunch is that sending every question, even the easy ones, through a team of agents would burn money. Am I right to worry?**

You are. Anthropic's guide to building effective AI agents warns that the power of multi-agent systems, in which several specialized agents share a task, comes with proportional complexity in both architecture and operational costs. These architectures consume tokens rapidly, so the guide says they call for tasks whose business value justifies the increased cost. Its design advice is to build the system so that it scales effort appropriately, which means simple queries shouldn't trigger expensive multi-agent workflows.